**`EnvironmentCreateParams::new(...)` worked, so is the agent built the same way?**

*I expected the Rust SDK to be symmetrical here and started typing the agent's name into a `new` call. This is for Claude Managed Agents.*

The two types are constructed differently. An environment's params take the name straight in `new`, whereas an agent's params start from a builder that receives the name and model:

```rust
let env = EnvironmentCreateParams::new("my-dev-env");

let agent = AgentCreateParams::builder()
    .name("Coding Assistant")
    .model("claude-opus-5-6")
    .build()
    .system("You are a helpful coding assistant.")
    .add_tool(toolset);
```

Notice that `.system(...)` and `.add_tool(...)` follow `.build()`; `toolset` is the agent toolset you configured earlier. Import `EnvironmentCreateParams` from `anthropic::types::beta::environments` and `AgentCreateParams` from `anthropic::types::beta::agents`, both part of the beta API.